Grace teaches programming and is trying the redesigned Claude Code interface in VS Code. She queued a message with a typo, lost a reply to a dropped connection, and wants a way back to the earlier design.

Claude Code 2.1.334 added these features to the extension's new look:

- Queued messages have Remove, Edit and Send now, so Grace can fix her typo.
- A Try again button appears under replies that failed on a server error, overload or lost connection.
- Text selected in a reply offers Quote and Side question.
- Mermaid diagrams show in Claude's replies, with Show source to read their text.
- Session history puts a "Needs input" label on a session she switched away from that is waiting for her.
- The command menu has "Turn off new look…" for leaving the design.